Usage caps, token limits and caching options can't be attached to the consulting model of a Claude Managed Agents (beta) agent. The fields `max_uses`, `max_tokens` and `caching` belong to the advisor server tool on the Messages API only. In Managed Agents you choose two things, whether consulting is on and which model gives the guidance, written as `{"type": "enabled", "model": "..."}`. Consulting stays off by default, and Amazon Bedrock doesn't offer it. That two-field object is the value of the `advisor` setting inside the agent's `multiagent` block.